**I always thought Sentry was just for crashes in ordinary app code. Does it have any place in debugging an agent built on Claude?**

It does. Sentry is meant for debugging both broken code and misbehaving agents, and it is one of Anthropic's partner platforms for OpenTelemetry tracing. You can send traces of Claude requests to it over OTLP, the OpenTelemetry Protocol.

What shows up depends on which tracing you enable. SDK tracing, set up in code, covers client tools run by the tool runner. API tracing, set up in the Claude Console or with the Admin API, covers Managed Agents turns and server tools; it needs Admin permission and is available on the Claude API, Claude Platform on AWS, and Claude Models on Google Cloud (Anthropic managed). Enabling both puts a request's SDK and API spans in one trace.